Kenji, a contractor setting up Claude Code access for a retail client, has a signing key, an OAuth secret, a database URL and a config file scattered across his shell session. He needs a proper home for them before deploying.

The Google Cloud worked example for Claude apps gateway (not a supported production deployment) puts them in Secret Manager as four secrets:

- `gateway-jwt-secret`, generated with `openssl rand -base64 32`
- `gateway-oidc-client-secret`, taken from the OAuth client in Google Cloud Console
- `gateway-postgres-url`, the connection URL of the Cloud SQL database
- `gateway-config`, the full contents of `gateway.yaml`

Creating the secrets isn't enough. The `claude-gateway` service account, which the gateway runs as, must be granted `roles/secretmanager.secretAccessor` so that it can read them.